A coding task may need specification PDFs as input, and an answer may need grounding in policy or contract documents. Enterprise files can become a searchable Q&A corpus, large document sets can be prepared for a RAG pipeline, and forms, invoices or contracts can yield structured fields against a JSON schema. All five of these are given as common uses in the Claude marketplace listing for Unstructured Transform, a plugin that turns documents into AI-ready structured data.